A genealogy app needs Claude to count matching records with `grep Smith births.txt | wc -l` and save results to files. The developer intends to copy a ready-made command check and wants to know beforehand whether these jobs will pass.

They won't. Anthropic's example Python validator for the Claude API's bash tool (`bash_20250124`) refuses any of these operators written as a separate word:

```python
SHELL_OPERATORS = {"&&", "||", "|", ";", "&", ">", "<", ">>"}
```

Left unchanged, it rejects spaced `&&` chaining, pipes and redirection. Anthropic's other bash tool examples depend on those forms, as in `cd /tmp && pwd`.

The sample set is not a platform rule. Each application decides which commands and operators it allows, so the developer can adjust the check to permit `|` and `>`. Whatever the choice, the check remains a tripwire, and isolation in a container or virtual machine is the real control.